The maker of a website link-checking service opens only ordinary web addresses and never wrote support for running scripts in a page. She needs to know what to send back when Claude asks for something her code declines to do.

In the browser use tool (`browser_toolset_20260801`) on the Claude API, a refusal is reported like any other failed call: a `tool_result` with `is_error: true`, explanatory text and `"toolset_name": "browser"`. A refused URL scheme looks like this:

```json
{
  "type": "tool_result",
  "tool_use_id": "toolu_01LeUTyqkhRxBFq1QTG3pkwN",
  "toolset_name": "browser",
  "is_error": true,
  "content": "Error: Navigation refused. Only http and https URLs are allowed."
}
```

The toolset's individual tools are called members. When Claude calls a member that is disabled or unimplemented, the result has the same shape with different text, for example `Error: javascript_exec is not enabled in this environment.` Neither result carries a `browser_state` block, the block that reports tabs.